# Questions and answers: the caller's intent under the anthropic-sdk-rust rules

These answers follow the CLAUDE.md file of Anthropic's anthropic-sdk-rust repository, which sets design rules for the project's client library code.

**May the library tidy up a request that the caller built?**
No. It sends what was passed. Hoisting, merging, reordering, defaulting and dropping parts of the request are all ruled out.

**Should it reject a media type, length or format before sending?**
That job belongs to the API, which rejects what it doesn't support and gives the caller an actionable error. Client-side checks are reserved for things the API never sees, and the size of a local file is CLAUDE.md's example. If the client needs a cap for its own safety, the cap is configurable.

**Can the environment win over a value set by the caller?**
The environment never overrides a value the caller set on purpose, unless the caller asks it to.

**How does a caller disable a client-level setting for a single request?**
An on/off option accepts both values for that purpose. The option rules also call for one way to do each thing, and for the default to appear in the option's doc comment.

**What happens when a header already has a value?**
It depends on the header. One that holds a list gets the new item appended and is de-duplicated, not overwritten. One that holds a single value is replaced, which prevents it from being sent twice.

**Can a helper, meaning hand-written public code on the generated client, invent its own retry policy?**
Its retry loop follows the client's rules. Statuses 408, 409, 429 and 5xx are retryable, delays carry jitter, and delays are capped.